**Design note: a recurring memory refresh built on dreams**

*Context.* Our Python service periodically creates a dream in Claude Managed Agents. A dream is an asynchronous job, in research preview on the Claude API, that reads an input memory store and past sessions and writes a separate output store. The service also prunes old stores and sessions.

*Decision 1: we protect the inputs ourselves.* While a dream is `pending` or `running`, the platform returns 400 for attempts to archive that dream, but this guard does not extend to its stores. If pruning archives or deletes the input store mid-run, the dream fails with `input_memory_store_unavailable`. Deleting one of its input sessions produces `input_session_unavailable`. The pruner therefore skips everything that an unfinished dream lists as input.

*Decision 2: input errors are routed by cause.* The two "unavailable" types mean that an input was removed after the dream was created, so they prompt a check of the pruner. A third type, `input_memory_store_too_large`, means that the store is over the pipeline's size limit, and it goes to the store's owner.

*Decision 3: token totals wait for stable numbers.* After an operator cancels a dream, `usage` might continue to move for a few seconds as in-flight work finishes. The service keeps polling and saves the count only once `usage` has stabilized.

*Decision 4: only reviewed, `completed` output is promoted.* The service selects the `memory_store` entry of `outputs` by its type and passes the ID in `resources` when it creates a session:

```python
output_store_id = next(
    output.memory_store_id for output in dream.outputs if output.type == "memory_store"
)

session = client.beta.sessions.create(
    agent=agent_id,
    environment_id=environment_id,
    resources=[
        {"type": "memory_store", "memory_store_id": output_store_id},
    ],
)
```